A development team that already knows AWS services can put that familiarity to use when adding generative AI to its applications. Secure integration and deployment of generative AI capabilities, done with the AWS services the team already uses comfortably, is something Amazon Bedrock enables. Anthropic's Claude models are among the foundation models that the team can reach through Amazon Bedrock's single API.